**`user.message` for runs that act on outside records**

`user.message` is the right kickoff event for a Claude Managed Agents session whose effect lands in another system, for instance a run that changes tickets and produces no artifact. It also fits conversational sessions and agents that answer a stream of questions or requests. The other kickoff, `user.define_outcome` with a rubric, is the default only when the job is one deliverable. A session uses one of these two events to start, never both.